The sign-in step of Ingrid's Zoom App fails somewhere after the user approves access. Ingrid, who develops scheduling tools for a property management office, cannot tell what actually reached the server on her laptop.

Her traffic already passes through ngrok, the HTTPS tunnel used for local Zoom App development, and ngrok provides a request inspector. This is a local web UI that shows all HTTP requests to the tunnel, along with request and response headers and bodies. It can also replay failed requests.

The Debugging Guide in the Zoom plugin for Claude calls the inspector "invaluable for debugging OAuth redirects and API calls." Ingrid opens it, looks for the request to her OAuth redirect URL, `https://xxxxx.ngrok.io/auth`, and reads its headers and body. After changing her code, she replays the failed request from the inspector.